If the 1Password browser extension's interface disappears when Claude starts controlling the browser, the extension has locked itself down automatically. In that state, only the logins and one-time codes approved for the task at hand are usable by Claude, while the remaining vault items cannot be reached. 1Password calls this protection Agentic Mode, and it applies any time an AI agent has control of the browser.